What happened determines how it gets logged in Anthropic's On-Call Kit. When an incident has been resolved, or a hypothesis has died, the default format applies, which is the incident entry. When the work ran long or ended without a conclusion and its trail is worth keeping, it becomes an investigation entry. A tool or environment surprise that falls short of being an incident is written as a GOTCHA one-liner. These are the three kinds of entry that the kit's `lessons.md` incident log template defines.